A program officer at a foundation is asked to fund a software rollout for a very large food bank network and wants an example of how quickly planning can happen at that size. Anthropic's case study of Mid-Ohio Food Collective supplies one from Houston, where the food bank serves roughly 1,600 partner agencies across 18 counties. The Food Collective mapped that food bank's entire neighbor-services model against FreshTrak, its platform for pantries and food banks, in a single working session. It left with a 90-day build plan. The result reported is the plan itself; the case study does not say the build was finished. Chief Innovation Officer Nick Davis said of the wider expansion, "We just couldn't have taken it everywhere so quickly. Now we can."